**Q: I'm mapping Claude Code's cache token fields to the OpenTelemetry GenAI semantic conventions. I had cache writes down as `gen_ai.usage.cache_creation.input_tokens`. Is that still the name?**

That is the name in older versions of the conventions. The conventions define separate attributes for cache reads and cache writes, and Claude Code's fields map like this:

| Claude Code attribute | GenAI conventions attribute |
| - | - |
| `cache_read_tokens` | `gen_ai.usage.cache_read.input_tokens` |
| `cache_creation_tokens` | `gen_ai.usage.cache_write.input_tokens` |

Your existing mapping isn't automatically wrong. Use whichever cache write name your backend expects: keep `gen_ai.usage.cache_creation.input_tokens` if it follows the older conventions, and otherwise use `gen_ai.usage.cache_write.input_tokens`.